**A preparation sequence for Binder Gauntlet on Kubernetes**

This sequence takes a user of Binder Gauntlet, the binder design plugin in anthropics/life-sciences, from reading about Route B to having a filled-in configuration. Route B is the option in which a Claude Code session submits GPU steps to a cluster as batch jobs.

**Stage 1: know what has been tested.** According to the plugin's cluster README, Route B is written down but has not yet been run on a customer's cluster. Many runs of the design loop have been made on single data-centre GPUs, which is Route A. Driving each step through a scheduler from a Claude Code session is the untested part, so node selection, storage and the image may need site-specific changes.

**Stage 2: obtain a namespace and a narrow identity.** The identity is limited to one namespace, with no cluster-wide rights and no node access. Within it, the identity must be able to create, get, list, watch and delete Jobs, Pods and PersistentVolumeClaims, read `pods/log` and use `pods/exec`. The README's example Role, `binder-design`, is enough on a default cluster. Some sites also require quotas, priority classes or pod-security labels on the namespace, so the Role should be checked against admission policies.

**Stage 3: arrange the work volume.** One PersistentVolumeClaim is mounted by every job at `/work`. With a ReadWriteMany storage class, pods may land on any GPU node. Without one, ReadWriteOnce works if a `kubernetes.io/hostname` selector pins all pods to one GPU node, which is fine for a first run. When the weights are in the image, tens of gigabytes is enough.

**Stage 4: write it down.** The "Where the GPU work runs" section of `TOOLS.md` receives the context, namespace, image, GPU resource name, node selector and tolerations, storage class and a short run id.